The Getty Images MCP server for Claude has four search tools. Their names pair a content type, creative or editorial, with a medium, images or videos:

- `search_for_creative_images_by_phrase`
- `search_for_creative_videos_by_phrase`
- `search_for_editorial_images_by_phrase`
- `search_for_editorial_videos_by_phrase`

All four appear among the tools on the server's listing in the Claude marketplace on claude.com, and every name ends in `_by_phrase`.